**Code review: a response logger for Claude calls made with the OpenAI Python SDK**

A teammate is evaluating Claude models through the Claude API's OpenAI SDK compatibility layer, which accepts requests from an official OpenAI SDK. The submitted helper records details of each `response` returned by `client.chat.completions.create`:

```python
def summarize(response):
    rows = []
    for choice in response.choices:
        rows.append({
            "text": choice.message.content,
            "refusal": choice.message.refusal,
            "audio": choice.message.audio,
            "tier": response.service_tier,
            "fingerprint": response.system_fingerprint,
            "prompt_details": response.usage.prompt_tokens_details,
        })
    return rows
```

**The loop never repeats.** The compatibility layer returns exactly one entry in `choices` every time, so `response.choices[0]` can replace the loop and the list of rows.

**Two message columns stay blank.** `choices[].message.refusal` and `choices[].message.audio` are always empty through this layer. An empty `refusal` value therefore says nothing about what the model wrote.

**The tier and fingerprint columns carry no data.** `service_tier` and `system_fingerprint` are always empty, and so is `logprobs`, in case anyone plans to add it later.

**The token breakdown is unavailable.** Neither `usage.prompt_tokens_details` nor `usage.completion_tokens_details` is ever filled in. The plain counts `prompt_tokens`, `completion_tokens` and `total_tokens` have full support and belong in the log in their place.

Suggested revision:

```python
def summarize(response):
    return {
        "text": response.choices[0].message.content,
        "prompt_tokens": response.usage.prompt_tokens,
        "completion_tokens": response.usage.completion_tokens,
        "total_tokens": response.usage.total_tokens,
    }
```